A refusal can come back from Claude Opus 5.6 or Claude Sonnet 5.6 with no error even though fallback models were configured. One cause is that the request belongs to a message thread, the beta Messages API feature (header `message-threads-2026-08-12`) that keeps the conversation on the server: on threads with these two models, the API might pass over the fallback models silently. Sending the whole conversation with no `thread` field, or disabling the thread on a tool runner, gets the models in `fallbacks` tried.